**Is that long build still doing anything?**

A mobile developer asks Claude Code in Claude Desktop to run a slow test suite in the background. Ten minutes later he cannot tell whether it is progressing or stuck, so he keeps typing "any output yet?" into the session.

Two additions in Claude Desktop v1.12603.1 (2026-06-11) let him check directly. First, the activity indicator in Code sessions gained a running-tasks button, which opens the Tasks panel. Second, Bash rows in the Background tasks panel, the entries for shell commands, became openable to show their output. An opened row includes a live tail, meaning that the newest output appears while the command is still running.

To follow his tests, he opens the Bash row for the test command in the Background tasks panel and watches the lines arrive.